At a news publisher, the authorization server's default profile issues long-lived tokens with a refresh token and a company-wide audience. A developer is about to reuse that profile for fact-checking agents that call an archive tool server.

The agents run in a self-hosted Claude Managed Agents deployment, which obtains access tokens by trading workload authorization grants, JWTs that it signs. Tokens issued for these grants need a narrower profile with three properties:

- They are short-lived bearer tokens.
- No refresh tokens are issued.
- Each token has an audience that only the MCP server named in the request's `resource` parameter accepts.

For the publisher, a token requested for the archive MCP server carries an audience that no other service accepts. The archive server checks that audience, along with issuer, expiry, and scope, before it acts on a request.